A short-lived piece of work from Claude, such as a meeting brief or a mockup, can still contain something reusable. The two parts to examine before throwing it away are its prompt and its layout. This recommendation concerns ephemeral artifacts, meaning things Claude makes that support one moment and get no upkeep. It comes from Kevin Martin, who wrote in his December 16, 2026 article "How the Claude Code team uses Artifacts": "Before you let an ephemeral artifact go, check whether the prompt or the layout are worth keeping."